**Questions and answers on the Apify plugin for Claude**

*How does Apify describe itself in the Claude marketplace?*
Its listing states that "Apify is the world's largest marketplace of tools for web scraping, crawling, data extraction, and web automation." The superlative is the listing's claim about Apify.

*How many tools does the plugin list?*
The listing names 23 tools for the plugin.

*Which of them begin with `apify--`?*
Four do: `apify--web-fetch`, `apify--website-content-crawler`, `apify--rag-web-browser` and `apify--screenshot-url`. The prefix has a double hyphen, and the words after it are joined by single hyphens.

*Does the plugin have tools for key-value stores?*
Yes, it has four. The shortest name is `get-key-value-store`. The other three extend it with one more word: `get-key-value-store-keys`, `get-key-value-store-list` and `get-key-value-store-record`.

*Are any two of these names easy to confuse?*
The names `apify--web-fetch` and `apify--website-content-crawler` share the opening characters `apify--web`, but they are separate tools. Among the key-value store tools, the endings differ in number: `-keys` is plural, while `-record` is singular.

*Do the key-value store tools use the `apify--` prefix?*
No. All four key-value store tools start with `get-`, and the `apify--` prefix belongs only to the browser, screenshot, fetch and crawler tools named above.